**I exported my moved Claude Design project as HTML and got just one page. How do I get everything out, including an animation?**

HTML exports in Claude include only the page you have open. For every page in one file, choose "All pages (.pdf)" or "All pages (.png)" in the Export menu, and keep the tab on screen until it finishes. For every file in the project, choose "Entire project (.zip)."

On an animation page of a project moved from standalone Claude Design, click the download icon and pick "Video (.mp4)." That export pauses while the tab is in the background. If your browser can't export video, try Chrome on a computer.